When an MCP server asks a user for input, the user needs a readable explanation of why, and the client needs to know whether to collect a form or navigate to a URL. The 2026-07-28 Model Context Protocol specification covers these needs with two string parameters on `elicitation/create`: the explanation goes in `message`, and the type, `form` or `url`, goes in `mode`. A server may leave out the type only for form requests, which clients must then handle as form mode, as in this example:

```json
"params": {
  "message": "Please provide your contact information",
  "requestedSchema": {
    "type": "object",
    "properties": { "name": { "type": "string" } }
  }
}
```